**The "Custom" role without a group in Claude Enterprise**

"Custom" is the member role in Claude Enterprise that places a person's access under the group-and-role system: permissions come from the custom roles assigned to the member's groups. A "Custom" member who belongs to no group has no custom role permissions at all. Every feature that requires a permission is greyed out or hidden for them. Each member set to "Custom" should be in at least one group that is assigned to a custom role.